Which end customer does a request belong to? With Enterprise Frontier Safeguards (EFS, beta) on Claude Models on Google Cloud (Google managed), the platform answers by attaching the customer's `uprof_` profile ID, as in this Python SDK example:

```python
client = AnthropicVertex(project_id=project_id, region="us")

client.messages.create(
    model="claude-fable-5-2",
    max_tokens=256,
    messages=[{"role": "user", "content": "Hello"}],
    user_profile_id="uprof_011CZkZCu8hGbp5mYRQgUmz9",
)
```

The SDK turns that argument into a header. Should the platform relay its end customers' own headers, it has to replace whatever they sent for this one, named `anthropic-user-profile-id`.